Step away from a Claude Code terminal session for a few minutes and, on your return, a one-line recap of the session is waiting. You get this without configuring anything, since the recap is on while its setting is unset. The exception is non-interactive mode, where no recap is ever displayed. The Boolean key behind the behavior is `awaySummaryEnabled`, and all four kinds of settings file (user, project, local and managed) accept it.